**Safety and observability on Claude Models on Google Cloud (Anthropic managed)**

Claude Models on Google Cloud (Anthropic managed), the Anthropic-run Claude API reached through a Google Cloud project, supports classifier refusals and streaming refusals. It also supports OpenTelemetry, with API tracing and SDK tracing, and SDK middleware. In beta, it offers three fallback features listed under classifier refusals: client-side fallback, server-side fallback and fallback credit. Enterprise Frontier Safeguards is in beta too, along with Enterprise Frontier Safeguards for customer traffic and the Safety Cases API.